A lab technician's instructions for Claude cover routine sample reports, but he also has lengthy equipment documentation that matters only now and then. He would like it available without having it read on each use.

Linked files serve this purpose in a Claude skill, which is a folder built around a SKILL.md instruction file. According to Anthropic's "Complete Guide to Building Skills for Claude", linked files are the third level of progressive disclosure, the three-level system that skills use. They are additional files bundled within the skill directory that Claude can choose to navigate and discover only as needed. The first level, the YAML frontmatter, is always loaded, and the second, the SKILL.md body, loads when Claude thinks the skill is relevant. The technician can place his documentation in the optional references/ directory, which holds documentation loaded as needed.